If your AI security server keeps timing out, returning error statuses or otherwise failing to deliver verdicts, Anthropic eventually stops contacting it. From then on enforcement is off, and the failure handling setting (block, or proceed without inspection) decides the outcome of all requests in the organization. The failures have to be sustained and attributable to your server. The mechanism is the circuit breaker of Inference hooks, a feature that only Claude Enterprise organizations can use.